**Q: Where does cash-flow-snapshot get its inputs in the worked example?**

From two connectors. In the worked example of the cash-flow-snapshot skill in Anthropic's Small Business plugin, QuickBooks supplies accounts receivable (AR) aging, meaning the open invoices with their amounts, due dates and days outstanding. QuickBooks also supplies fixed costs from recurring accounts payable (AP): payroll, rent and software subscriptions. PayPal settlements supply each customer's historical payment lag, recorded as a mean lag, a standard deviation and the number of payments on record. In the sample data, BlueSky LLC has a 7-day mean lag, a 2-day standard deviation and 8 payments on record.